A team lead at a logistics startup has to tell his developers what a new Claude integration can do before he approves its use. He wants the full inventory of its functions, with exact names.

For the Convex connector in the Claude marketplace, the inventory has four entries. A tool here is a named function the connector makes available to Claude:

- `start_convex_app` helps start a new Convex app.
- `add_convex_to_existing_project` covers adding Convex to a project that already exists.
- `get_convex_scaling_guidance` gives advice on scaling.
- `get_runbook` retrieves the Convex runbook, whole or by section.

The lead can also report that all four tools return instructions and reference material drawn from official Convex guidance for full-stack JavaScript and TypeScript applications. None of them executes commands or deploys applications.